# Briefing: linting, building and releasing the Anthropic SDK for Python

**Scope.** This briefing covers what CONTRIBUTING.md in anthropics/anthropic-sdk-python says about code style, packaging, publishing and licensing.

**Code style.** The repository relies on ruff as both linter and formatter. Running `./scripts/lint` lints the code. Running `./scripts/format` formats it and fixes all ruff issues automatically.

**Local builds.** A distributable version of the library comes from either of two commands:

```sh
$ uv build
# or
$ python -m build
```

The build leaves two files in `dist/`: a `.tar.gz` containing the source files, and a `.whl` (wheel) meant for efficient installation with `pip install ./path-to-wheel-file.whl`.

**Normal release path.** Changes made through the automated release PR pipeline should publish to PyPI automatically.

**Manual release path.** When changes aren't made through that pipeline, a maintainer may want to release manually. The tool for this is the `Publish PyPI` GitHub action, defined in `publish-pypi.yml`, and it requires an organization or repository secret to be set up.

**Prohibited path.** The guide states: "Don't publish from your own machine." The `bin/publish-pypi` script exists only for the GitHub workflow, and having a `PYPI_TOKEN` set in the environment does not change that.

**Licensing.** Anyone who contributes to the repository agrees that their contributions are licensed under the Apache License, Version 2.0.